After losing a scratch folder, Mei wants Claude Code to refuse delete commands, and she would rather not build JSON in Bash. A `PreToolUse` hook, a script Claude Code runs before a tool call, can do this with exit code 2 and a message on stderr:

```bash
#!/bin/bash
input=$(cat)
command=$(jq -er '.tool_input.command // ""' <<<"$input") || { echo "Blocked: can't read hook input" >&2; exit 2; }

if [[ "$command" == rm* ]]; then
  echo "Blocked: rm commands are not allowed" >&2
  exit 2
fi

exit 0
```

Exit 2 is a blocking error, and on events that can block, Claude Code stops the action. For an event such as `PreToolUse`, the block holds when stdout is empty, plain text, unparseable JSON, or JSON that fails schema validation. In all four cases the hook's stderr becomes the reason, so Mei writes her explanation there. This script only catches commands that start with `rm`.